**Do cached tokens count when Haiku 5.5 picks its price tier?**

*My prompts are mostly a big cached prefix plus a short question. I figured only the uncached part decides whether I'm over 100,000 tokens.*

The cached part counts. Claude Haiku 5.5 is priced by prompt length, with one set of rates for prompts up to 100,000 tokens and a higher set above that. On a model priced this way, prompt cache reads and cache writes both count toward the request's prompt length. A cache read on Haiku 5.5 is $0.01 per million tokens in the lower tier and $0.05 in the upper tier.

More generally, the prompt caching multipliers stack with Claude's other pricing modifiers, such as the Batch API discount, long context pricing and data residency.